**Listing and deleting Zoom Video SDK cloud recordings**

`GET /videosdk/recordings` (`recordingsList`) lists the cloud recordings of an account in the Zoom Video SDK API. The path `/videosdk/sessions/{sessionId}/recordings` narrows the target to one session, where GET lists its recordings and DELETE removes them. Adding `{recordingId}` to that path lets DELETE remove one recording file.

```
GET    /videosdk/recordings
GET    /videosdk/sessions/{sessionId}/recordings
DELETE /videosdk/sessions/{sessionId}/recordings
DELETE /videosdk/sessions/{sessionId}/recordings/{recordingId}
```